**Which config files does `/demand-received` read?**

Besides the incoming letter, the `/demand-received` skill in the claude-for-legal litigation-legal plugin tells Claude to load two files:

```
~/.claude/plugins/config/claude-for-legal/litigation-legal/matters/_log.yaml
~/.claude/plugins/config/claude-for-legal/litigation-legal/CLAUDE.md
```

The `_log.yaml` file is the matter log, scanned for related matters in the portfolio cross-check. `CLAUDE.md` supplies three things. Risk calibration feeds the merit assessment. The dispute landscape shows whether the sender is a frequent adversary. The demand-letter practice sets the house tone and the response defaults.